Agent Approval Check, which requires human approvals on agent-authored pull requests and lives in anthropics/claude-code-action, has two inputs that let a PR pass automatically. `exempt_path_prefixes` auto-passes PRs that touch only the listed prefixes. `exempt_head_branches` auto-passes PRs whose head branch matches one of the listed globs. Both are empty by default. The README warns users to leave `exempt_head_branches` empty, because branch names are attacker-controlled and so are not a safe place to encode trust.